If Claude appears to be down and a user wants to know the current state of the platform, there is a place to look that does not involve messaging support. Platform status can be checked at any time on Anthropic's status page. Because support conversations are asynchronous and response times vary by plan and severity, the status page is a useful check during an outage.